# Troubleshooting: Too Much Traffic From a Crawler That Appears to Be Anthropic's

**Symptom.** Server logs show more requests than the site owner wants from a crawler identified as ClaudeBot, the robot Anthropic uses to collect web content that could contribute to model training.

**Check where the traffic comes from.** Anthropic provides a list of IP addresses for its crawlers. When a crawler's source IP address is on that list, it indicates that the crawler is coming from Anthropic. Compare the addresses in the logs against the list before deciding on a fix.

**Know the intended behavior.** Anthropic holds the principle that its crawling should be neither intrusive nor disruptive. It aims for minimal disruption by being thoughtful about how quickly it crawls the same domains and by respecting Crawl-delay where appropriate.

**Limit the activity.** Crawl-delay is a non-standard extension to robots.txt, the file of crawler directives in a site's top-level directory. Anthropic supports it as the way to limit crawling without shutting a bot out. An example entry is:

```
User-agent: ClaudeBot
Crawl-delay: 1
```

**Report a suspected malfunction.** A site owner who believes that ClaudeBot, Claude-User or Claude-SearchBot is malfunctioning, or who has further questions about them, can email Anthropic. The message should come from an address that includes the domain in question. For a report about `example.com`, that means writing from an `example.com` address, since Anthropic otherwise has difficulty verifying the report.